The `id` of a Claude Tag Bundle credential survives an update made through the Claude Tag API (beta, Claude Enterprise organizations only), but it doesn't survive a secret replacement in claude.ai. When a person replaces the secret there, the credential receives a new ID and requests to the previous one return `404`. Listing the Bundle's credentials shows the current ID, as in this Python example:

```python
client = anthropic.Anthropic()

credentials = client.beta.organization.claude_tag.bundles.credentials.list(
    "capp_011CZkZjLP1cWxj5EtMmdgbq"
)

for credential in credentials:
    print(credential.id, credential.display_name)
```